The agent that a property management company uses to enter lease data automatically tries again whenever a task fails. Its maintainer runs Claude Sonnet 4.6 at a high reasoning setting and suspects he is overpaying. Anthropic's tests, reported May 13, 2026 in "Best practices for computer and browser use with Claude", support the suspicion. On end-to-end UI automation tasks with Claude 4.6 models, medium effort (effort controls thinking depth) was the sweet spot. It reached close to the highest task success rate with roughly half the output tokens of high, and performance somewhat plateaued beyond it. When tasks were retried, medium and high converged to the same success rate, so high may help on a first try while medium may get there as reliably over several attempts. He passes these arguments to `client.beta.messages.create`:

```python
thinking={"type": "adaptive"},
output_config={"effort": "medium"},
```